**Can any organization use the RBAC Groups API?**

*I figured that anyone with an API key could manage RBAC groups. Our organization isn't on Enterprise, but I was about to build a small admin tool around the `/v1/organizations/rbac_groups` path. Is that fine?*

No, that plan won't work for your organization. The RBAC (role-based access control) Groups API in the Claude API is limited to Claude Enterprise organizations. The restriction applies to the API as a whole, so it includes calls such as deleting a group with `DELETE /v1/organizations/rbac_groups/{rbac_group_id}`. If your organization isn't a Claude Enterprise organization, these endpoints aren't available to it, and an admin tool built on them has nothing to call.